Who holds the key that encrypts your Claude Platform data? It can be your own organization. You keep the key in a key management service that you run an account with, which can be Azure Key Vault, Google Cloud KMS or AWS KMS, and Anthropic uses that key when it encrypts the data. The arrangement is called a customer-managed key, shortened to CMEK. An organization needs access to the feature before it can attach a key to a workspace.